**Q: Some of our Slack channels include outside contractors as guests, and a couple are shared with a partner firm. Is there a Claude Tag setting for how Claude acts there?**

Yes, `guest_policy` covers both cases. This channel setting in the Claude Tag API (beta, Claude Enterprise plans) controls what Claude does while a Slack guest is in the channel, and in channels shared with another company. Its value is an object with a `type`: `{"type": "restrict"}`, `{"type": "channel_only"}`, or `{"type": "allow"}`. Send it inside `settings` in a POST to `/v1/organizations/claude_tag/slack_channels/$CHANNEL_ID`, where `CHANNEL_ID` is the channel's `slch_` ID:

```json
{"settings": {"guest_policy": {"type": "restrict"}}}
```

Not every settings value is available in every channel or organization.